# Worked example: reading an Inference hooks configuration record

Inference hooks sends an organization's prompts, responses and files, or their details, to an endpoint, and inference waits for that endpoint's verdict. The Compliance API logs changes to this setup. To fetch them, filter the activity feed by type:

```http
GET /v1/compliance/activities?activity_types[]=inference_hooks_config_updated&activity_types[]=inference_hooks_config_deleted
```

The first type is written when the configuration is created or updated, and the second when it is removed. Suppose one item in `data` includes these fields. The values are illustrative, not defaults, and other fields such as `actor` are omitted.

```json
{
  "type": "inference_hooks_config_updated",
  "enabled": true,
  "enforcement_mode": "prompt_and_response",
  "fail_mode": "fail_closed",
  "prompt_verdict_timeout_ms": 2000,
  "final_verdict_timeout_ms": 4000,
  "webhook_url": "https://hooks.example.com"
}
```

Reading it line by line:

- `enabled` is true, so enforcement is on after this change.
- `enforcement_mode` is `prompt_and_response`, so both prompts and responses are inspected. With `prompt_only`, prompts alone would be.
- `fail_mode` is `fail_closed`, so requests are blocked when the endpoint cannot be reached. The alternative, `fail_open`, would allow them.
- Inference waits 2000 milliseconds for the verdict on the prompt (`prompt_verdict_timeout_ms`) and 4000 milliseconds for the verdict on the response (`final_verdict_timeout_ms`).
- `webhook_url` identifies the endpoint's scheme and host. The full address cannot be rebuilt from it, because the port, path and query are always left out. The field is empty when the address cannot be shown safely, and on activities recorded before it was limited to scheme and host.